A request ends up with two `anthropic-version` values when a Java interceptor still sets its version with `putHeader("anthropic-version", version)` under the Claude Java SDK for Claude API version `2026-10-21`. The client now adds the default version before interceptors run, and `putHeader` adds another. To override the default with your own version, switch the call to `replaceHeaders`.

```java
request.toBuilder()
    .replaceHeaders("anthropic-version", version)
    .build();
```